No machine that runs agents should hold the key that signs ceilings, according to the README of the openshell-policy quickstart in Anthropic's claude-quickstarts repository. A ceiling sets the most network access a kind of Claude Managed Agents agent may ever have, and the quickstart accepts none that is unsigned or changed since signing. The key in question is the policy owner's signing key.